**Q: When a `/math-proof:siege` run finishes its rounds, what actually gets written up?**

The `siege` skill, part of the math-proof plugin for Claude Code, runs a proof-draft step once the rounds have concluded. Its instructions for that step, the DRAFT BRIEF, go to the judge, the sub-agent that directs the attempt. The judge writes `DIR/proof.md`, where DIR is the run directory. That file has to contain three things. The first is the strongest route to the goal, meaning the most complete argument the attempt found, with its full argument spelled out. The second is a short note on every other route worth recording. The third is an honest statement of anything that remains a gap.